Riders chatting with a bike-rental support bot sometimes stare at a spinner for the full ten minutes, even though every background job is already done. The bot's loop sleeps whenever `claude-opus-5-6` asks to pause, without checking anything first.

The bot uses async tools on the Claude Messages API. Once the wait tool is in `tools`, Claude can call `wait` in any response, even when no call is running. Holding such a call (leaving it unanswered) achieves nothing, because no result can arrive. The application tracks running calls itself, so it should check that list and answer at once when the list is empty.

For a message that carries no late result (a further `tool_result` for an earlier call) and leaves no call running, Anthropic recommends this `content`:

```json
{ "type": "tool_result", "tool_use_id": "toolu_02", "content": "No call is running." }
```